An operations analyst built an alert that posts "update failed: 400" to the team chat whenever a change to a Claude Workspace is rejected. Nobody can act on it, because more than twenty different failures share that status. The Claude API's beta Update Workspace endpoint, `POST /v1/organizations/workspaces/{workspace_id}`, puts a specific code in the response body at `error.details.error_code`.

Her alert should read that value and print it. It tells apart, for example, `storage_attach_limit_reached` (HTTP 400), `workspace_changed_concurrently` (HTTP 409) and `change_outcome_unknown` (HTTP 503). The endpoint can also return the Claude API's general HTTP errors, as any method can, so her handler needs a fallback path for failures that match none of the endpoint-specific codes.